Which crates does `#[derive(Debug, Deserialize, JsonSchema)]` rely on when the struct describes a Claude API response in Rust? `Deserialize` comes from `serde`, `JsonSchema` comes from `schemars`, and the client comes from `anthropic`, the Claude Rust SDK. Adding the crate names is only part of the setup for structured outputs, where Claude's JSON follows a schema. Two features are enabled as well, written `serde/derive` and `anthropic/schemars`. One Cargo command covers both parts:

```bash
cargo add anthropic schemars serde --features anthropic/schemars,serde/derive
```